**Why a plugin's skill shows up with a prefix**

Skills with the same short name could conflict inside one Claude Agent SDK session, for instance when two loaded plugins each ship a skill called `greet`. The SDK avoids this by putting the plugin's name in front of every plugin skill, with no setup by the developer. The `greet` skill from `my-plugin` becomes `my-plugin:greet`, and one from a plugin named `another-plugin` becomes `another-plugin:greet`. This automatic `plugin-name:skill-name` form is the skill's namespace, and it is the name to use when invoking the skill directly.